The order of entries in `usage.iterations` matters after threshold compaction, the Claude Messages API beta (`compact-2026-01-12`) that swaps older context for a summary at a token trigger. On a request that compacts, a `compaction` iteration comes first and the main `message` iteration follows it. The token counts of the final entry reflect the effective context size after compaction, for example 23,000 input tokens following a `compaction` iteration that had 180,000.